**Decision guide: keeping or turning off claude.ai sync in Claude Code**

Claude Code sessions in the terminal now receive the skills and plugins enabled on a claude.ai account, as long as the session is signed in with that same account. Anthropic provides a way to opt out, with one setting for skills and another for plugins.

| What you want in the terminal | What to do |
|---|---|
| Both your claude.ai skills and your claude.ai plugins | Sign in to Claude Code with the account where they are enabled, and don't opt out. |
| No skills synced from claude.ai | Set `syncClaudeAiSkills` to `false`. |
| No plugins synced from claude.ai | Set `syncClaudeAiPlugins` to `false`. |
| Neither skills nor plugins synced | Set both `syncClaudeAiSkills` and `syncClaudeAiPlugins` to `false`. |

The last word of each name shows what it covers: the setting ending in `Skills` governs skills, and the one ending in `Plugins` governs plugins. In each case the opt-out value is `false`.

One behavior matters to anyone who keeps skill syncing on. Claude may edit a synced skill while working in the terminal, and that edit isn't saved to the claude.ai account. When this happens, Claude Code tells you that the change isn't saved to your account, and it tells you how to save it. If you want the revised skill on your account, follow the instructions that Claude Code gives at that point.